# Code review: a todo logger for the TypeScript Agent SDK

This draft tries to log Claude's todo activity from a Claude Agent SDK session:

```typescript
import { query } from "@anthropic-ai/claude-agent-sdk";

for await (const message of query({
  prompt: "Create a static website and track progress with todos",
  options: { maxTurns: 15, env: { CLAUDE_CODE_ENABLE_TODO_TOOLS: "1" } },
})) {
  if (message.type !== "assistant") continue;
  for (const block of message.message.content) {
    if (block.type !== "tool_use") continue;
    if (block.name === "TaskUpdate") {
      const input = block.input as { taskId?: string; status?: string };
      console.log(`${input.taskId} -> ${input.status}`);
    }
  }
}
```

**Correct as written.** The loop keeps assistant messages, walks `message.message.content` and filters for `tool_use` blocks, which is how todo calls are found.

**The `env` value drops inherited variables.** In TypeScript, `env` replaces the subprocess environment, whereas the Python SDK merges it onto the inherited one. Change it to `env: { ...process.env, CLAUDE_CODE_ENABLE_TODO_TOOLS: "1" }`.

**The task ID read is too trusting.** Streamed `tool_use` input is the raw shape that the model emitted. Claude Code renames `id` or `task_id` to `taskId`, and `active_form` to `activeForm`, before executing the call, but the stream keeps the original keys. Widen the type and fall back:

```typescript
const input = block.input as { taskId?: string; id?: string; task_id?: string; status?: string };
const taskId = input.taskId ?? input.id ?? input.task_id;
if (taskId && input.status) console.log(`  ${taskId} -> ${input.status}`);
```

**New tasks are never logged.** Add a `TaskCreate` branch that prints `input.subject`. Those lines carry no assigned task ID, so pairing an update with its create requires capturing the IDs separately.

**The turn limit is unhandled.** If the session reaches `maxTurns` before finishing, the result message has the subtype `error_max_turns`, and a single-shot `query()` then throws an error that includes `Reached maximum number of turns`. Wrap the loop in a try block.